**Q: Which tools does the Filevine connector for Claude have for looking up contacts?**

The Claude marketplace listing for the Filevine API Connector includes these eight contact tools:

```
get_fv_app_Contacts
get_fv_app_Contacts_2
get_fv_app_Contacts_Countries
get_fv_app_Contacts_PrimaryLanguages
get_fv_app_Contacts_addresses
get_fv_app_Contacts_emailaddresses
get_fv_app_Contacts_phones
get_fv_app_Contacts_projects
```

All eight names start with `get_fv_app_Contacts`. The suffixes on six of them point to particular contact details: countries, primary languages, addresses, email addresses, phones and projects. The capitalization varies, with `Countries` and `PrimaryLanguages` capitalized and `addresses`, `emailaddresses`, `phones` and `projects` in lowercase.